Working on a Model Context Protocol (MCP) extension does not stop a developer from building a rival extension or protocol, licensing technology to third parties even for competing solutions, or declining to implement an extension at all. Participants accept that they may be competitors. An extension that becomes official brings no exclusivity with it, and those who maintain extension repositories serve as individuals applying their best technical judgment. All of this comes from the antitrust provisions in SEP-2133, dated 2025-01-21 and preserved with Final status.